Each morning a ski-report app has Claude visit resort websites, and some mornings the run takes far longer than others. The developer, working in Python, wants a duration logged for every browser action.

In the beta browser toolset of the Anthropic Python SDK, a driver subclass that overrides `execute(self, context, name, input)` can time each member call:

```python
import time


class TracedBrowser(MyBrowser):  # MyBrowser is your driver
    def execute(self, context, name, input):
        started = time.monotonic()
        result = super().execute(context, name, input)
        elapsed_ms = (time.monotonic() - started) * 1000
        call_id = context.tool_use.id if context.tool_use else "-"
        log.info("%s %s %.0fms", call_id, name, elapsed_ms)
        return result
```

The hook records the clock, delegates to the parent, logs the member `name` with the elapsed time, and hands back the result. The conditional on `context.tool_use` guards against a missing value by logging `-`. Since the override makes the SDK count every member as implemented, disable unsupported members in `configs` beforehand.